An API wrapper is the first thing to build when integrating Claude into a customer support workflow, and it can be kept simple. The wrapper surrounds the chatbot's existing code and exposes it as an HTTP service, with Flask or FastAPI as example tools for the job. One possible design for that service accepts the user's input and returns the Assistant response, meaning the reply from Claude, in its entirety.